A Go developer whose Enterprise Frontier Safeguards (beta) workspace request was only partly saved should read the response's message before retrying against the Claude Platform Admin API. If it asks for a storage field to be set to `none` beforehand, that change goes first and the same request follows. The field is `safeguards_storage`, which this developer writes as `SafeguardsStorage`, as a C# developer would. In Java or PHP it's written `safeguardsStorage`.